**Q: I'm new to the Zoom Meeting SDK. Once my Linux bot has subscribed to audio, what object actually receives the sound?**

A delegate class that you write. In the Linux transcription bot guide of the Zoom plugin (partner-built/zoom-plugin in the GitHub repository anthropics/knowledge-work-plugins), Step 5 defines a C++ class `TranscriptionAudioDelegate` that inherits from the SDK interface `IZoomSDKAudioRawDataDelegate`. The connection to the transcription service follows the object's lifetime: the constructor calls `connect()` on the client, and the destructor calls `disconnect()`.

```cpp
class TranscriptionAudioDelegate : public IZoomSDKAudioRawDataDelegate {
private:
    AssemblyAIClient transcription_client;
public:
    TranscriptionAudioDelegate() { transcription_client.connect(); }
    ~TranscriptionAudioDelegate() { transcription_client.disconnect(); }
};
```

This excerpt omits the audio callbacks and the optional debug file that the full class also contains.